**When the last option is the power switch**

A customer-support platform runs self-hosted Claude Managed Agents on Kubernetes. The on-call lead killed the processes in a compromised sandbox pod, yet it still shows `Terminating`, and its node is no longer `Ready`.

The pod's code can still run. The 6-minute bound applies to a `Ready` node, and on a node that isn't `Ready` there is no time limit.

Powering off the node's machine stops the code, at a price for other sessions. The node's other pods end too, their commands can run again, and all the node's sessions wait until the node is repaired or deleted.

If the lead can't wait, order matters: power off the machine first, and delete the node only afterward. This decision comes after force-stopping the session's work item (its entry in the environment's queue) and before revoking and replacing the credentials that the sandbox could read.